**Checklist: adding a new child organization to axt-verify monitoring**

Your parent organization on Claude Platform holds a Compliance Access Key, and a child organization with Access Transparency enabled needs its transparency log (in beta) verified. `axt-verify`, Anthropic's verifier for that log, handles one organization per copy.

- [ ] **Get the child's UUID from the Claude Console.** Switch to the child in the account menu at the bottom of the sidebar and open `platform.claude.com/settings/organization`, or look in the parent's list of organizations. Do not copy it from Compliance API responses, since those are what you are verifying.
- [ ] **Know what the UUID does.** `axt-verify` builds the expected log origin from `--org` and rejects every checkpoint, the log's signed commitment, whose origin line differs.
- [ ] **Confirm the toolchain.** Installation needs Go 1.27 or newer.
- [ ] **Supply the key through the environment.** The only place the tool looks is `ANTHROPIC_COMPLIANCE_ACCESS_KEY`; flags and files are not read for it.
- [ ] **Give the child its own state file.** Each child gets a distinct `--org` and a distinct `--state` path.
- [ ] **Schedule `run`.** Once a day is the minimum, and hourly is a reasonable choice.

```bash
go install github.com/anthropics/axt-verify/cmd/axt-verify@latest

export ANTHROPIC_COMPLIANCE_ACCESS_KEY="<your Compliance Access Key>"
CHILD_ORG="<child organization UUID from the Console>"
axt-verify --org "$CHILD_ORG" \
  --state "/var/lib/axt-verify/$CHILD_ORG.state" \
  run
```

Repeat the list for every further child organization, producing one scheduled copy of the command for each.